A `tool_addition` block in a mid-conversation system message became able to carry a tool's full definition on September 22, 2026. The capability launched in beta on the Claude API with the `inline-tools-2026-09-15` beta header. The definition takes this form inside the block:

```
tool: {"type": "tool_definition", "definition": {...}}
```

With it, you can add a tool, change its schema, or move a server tool to a newer version without editing `tools` or invalidating the prompt cache. Adding and removing tools by reference falls under the same header.